# Troubleshooting: background work in the TypeScript Agent SDK

These entries cover tools that handle background tasks, shells, agents and workflows in applications built on the TypeScript Agent SDK.

## `TaskOutputInput` no longer exists

**Cause:** Claude Code v2.1.277 removed the `TaskOutput` tool along with its `TaskOutputInput` type. The tool used to retrieve output from a background task that was running or had completed.

**Fix:** Drop references to both names. Claude now gets that output by opening the background task's output file with the `Read` tool.

## A rule naming `TaskOutput` has no effect, and nothing is reported

**Cause:** A `disallowedTools` entry or a deny rule that still lists `TaskOutput` is ignored, and no warning appears.

**Fix:** Search your configuration for the name yourself and delete the stale entry.

## `TaskStop` handling still looks at `shell_id`

**Cause:** `TaskStop` stops a running background task or shell by ID. In `TaskStopInput`, the `shell_id` field is deprecated.

**Fix:** Use `task_id`. As of Claude Code v2.1.198, `task_id` also accepts an agent-team teammate or a named background agent, identified by agent ID or by name.

```typescript
type TaskStopInput = {
  task_id?: string;
  shell_id?: string; // Deprecated: use task_id
};
```

## A `Workflow` call with `scriptPath` returns an error

**Cause:** The `Workflow` tool runs a script that orchestrates many subagents in the background. Its `scriptPath` field points to a script file on disk, such as the path that a previous run returned. Claude Code rejects `scriptPath` when the session's tools don't include `Read`.

**Fix:** Include `Read` in the session's tools. Note that `scriptPath` takes precedence over both `script` (inline code) and `name` (a built-in workflow or one saved in `.claude/workflows/`).